Repository removal from a Claude Tag Bundle takes one of three forms in the beta Claude Tag API for Claude Enterprise organizations. Send the list without the entry, send an empty list to clear all entries, or replace a covering `owner/*` wildcard with the GitHub repositories to keep (this counts as adding them, which organizations with restricted changes can't do). First check for access that remains, such as through another Bundle. This Python SDK call drops `acme/web` from a write list of `acme-labs/*`, `acme/api` and `acme/web`:

```python
client = anthropic.Anthropic()

result = client.beta.organization.claude_tag.bundles.repositories.update(
    "capp_011CZkZjLP1cWxj5EtMmdgbq",
    repositories=["acme-labs/*", "acme/api"],
)
```